# Design Note: Per-Request `_meta` in Stateless MCP

**Context.** SEP-2575 (created 2025-06-18, status Final) removes the initialization handshake from the Model Context Protocol (MCP). Values that the handshake used to negotiate need a new place to travel.

**Decision.** The proposal places five such values in per-request `_meta` fields: `protocolVersion`, `clientInfo`, `roots`, `logLevel` and `clientCapabilities`. They sit under the `io.modelcontextprotocol/` namespace. The justification is the specification's allowance for "purpose-specific metadata" reserved by definitions in the schema.

**Recorded risk.** SEP-2575 listed as an open question that `_meta` could become overloaded over time, and asked at what point top-level fields should be added again. It offered one possible dividing line. Required protocol-level fields, `protocolVersion` being the example, might live better at the top level, while optional or extension-provided values would stay in `_meta`. This was a suggestion for broader discussion rather than a rule.

**Recorded question on client metadata.** The proposal keeps two separate fields:

- `clientInfo`, of type `Implementation`, serves identity and UI.
- `clientCapabilities`, of type `ClientCapabilities`, serves feature negotiation.

A single field for all client metadata would reduce overhead in a per-request model, but the two purposes differ. Three options were left open: fold `clientInfo` into `ClientCapabilities`, keep it as its own per-request `_meta` field, or handle it through another mechanism, such as sending it only via `subscriptions/listen`.

**Later amendment.** Once the SEP was Final, PR #3002 made `io.modelcontextprotocol/clientInfo` optional request metadata. Clients SHOULD include it on every request unless they are specifically configured not to do so.